To declare the whole computer tool family in a Claude Messages API request, a developer adds a single nameless object to `tools`. Members that are switched off through its `configs` field are removed from the schema of the tool served to the model. This object is the computer toolset, and its type is `computer_toolset_20260801`. In the example, `zoom` is removed from the served schema:

```json
{"type": "computer_toolset_20260801", "configs": {"zoom": {"enabled": false}}}
```